Two limits appear when a lead agent's context holds everything about a Claude Agent SDK task. The first is volume: each worker's output lands in that context, which copes with four delegations but not four hundred. The second is interruption: the plan is stored nowhere except Claude's context, so stopping the run means the work begins again from scratch. Both belong to the subagent pattern, where a lead agent spawns workers turn by turn.